**The two values of `hold_reason`**

`hold_reason` explains why a Linked billing connection's tokens are on hold in Anthropic's Python refresh sample (Claude Platform OAuth, beta). The value `"lost"` is stored before the refresh token is sent. It's overwritten with `"invalid_grant"` when the first response's body contains `"error": "invalid_grant"`. Every later `refresh_connection()` call for that connection raises `RefreshOnHoldError` with a message that includes the connection ID and the stored reason.

```python
if error_body(response).get("error") == "invalid_grant":
    save_tokens(connection_id, replace(held, hold_reason="invalid_grant"))
    raise hold_error(connection_id, "The refresh returned invalid_grant.")
```